**Decision guide: who answers when Claude Code auto mode hands an action back**

Auto mode in Claude Code replaces most permission prompts with review by a classifier model. When the classifier doesn't settle an action, the outcome depends on whether someone is available to answer and on which mode is active.

| Situation | What Claude Code does | What you can do |
| :- | :- | :- |
| You see `Claude Code will automatically block this request` after three blocks in a row | Gives you two minutes to answer | Answer, or press the Up or Down arrow key to keep the prompt waiting |
| The two minutes pass unanswered | Blocks the action while Claude keeps working | Approve it on the **Recently blocked** tab in `/permissions` to let Claude retry |
| You switch modes while a classifier check is pending | Discards a verdict the new mode wouldn't have requested and prompts you | Answer the prompt |
| You switch to `dontAsk` while a check is pending | Auto-denies the action instead of prompting | No prompt appears to answer |
| A non-interactive `-p` run with no permission host passes a threshold (3 blocks in a row or 20 total) | Lets Claude keep working | Use a `PermissionRequest` hook, because a blocked main-conversation action runs only if one allows it |

Two details affect unattended work. After a countdown expires, the next prompt in that run of blocks waits until you answer, outside Code Mode. For the `-p` run in the last row, turning on `permissions.denyInsteadOfPrompting` makes the turn end after 20 consecutive blocked or refused calls.